**Language toolchains in the Managed Agents cloud sandbox: a textbook overview**

The languages pre-installed in a Claude Managed Agents (beta) cloud sandbox fall into two groups: those offered in several versions and those offered as a single version or toolchain. A cloud sandbox is the isolated Linux container that Anthropic runs for a `cloud` environment.

**Languages with several versions.** Python, Node.js and Ruby each have a default that the bare command runs. Typing `python3` gives 3.11, `node` gives 22 and `ruby` gives 3.3. Alongside them sit Python 3.10, 3.12 and 3.13, Node.js 24, and Ruby 3.1 and 3.2.

Selection follows two patterns. Python names the version in the command itself. Node.js and Ruby change the state of the current shell through a sourced script:

```bash
python3.12 --version   # a separate command for this version
source use-node-24     # this shell now uses Node.js 24
node --version
```

Ruby follows the Node.js pattern: source the `use-ruby-*` script for the wanted version, which is found on `PATH`.

**Languages without a version switch.** Go is 1.27, Java is OpenJDK 21, PHP is 8.3, and Rust is the stable toolchain supplied through rustup. C and C++ have two compilers, GCC 13 and Clang.

**Dependency and build tooling.**

| Language | Tools |
| --- | --- |
| Python | pip, uv, Poetry |
| Node.js | npm, Yarn, pnpm, Bun |
| Ruby | Bundler, RubyGems |
| PHP | Composer |
| Go | Go modules |
| Rust | Cargo |
| Java | Maven, Gradle |
| C/C++ | make, CMake, Ninja |